**Code sessions over SSH with AWS IAM Identity Center or Google sign-in**

Code sessions over SSH became available in Claude Desktop v20.12914.0 (2026-12-31) to users of third-party (3P) deployments who sign in with AWS IAM Identity Center or Google. The supported hosts were Linux and macOS machines. Users had to sign in on the host too, with one exception: with Claude Models on Google Cloud (Anthropic managed) and default scopes, Claude Desktop sent its own sign-in token to the hosts that the administrator allowed.